**Hiding terminal-oriented commands in Remote Control clients**

Some slash commands are oriented toward the terminal, and a Remote Control client may prefer not to show them. Release 0.3.229 of the Claude Agent SDK for TypeScript supplied the information for hiding them by extending the system init message with a new field. A client looking for it will find it under the name `terminal_slash_commands`.